**My local model sometimes goes quiet for more than five minutes mid-response, and Claude Code kills the stream. Is there a switch that makes it wait forever?**

There is a switch for that timeout, but it doesn't guarantee an unlimited wait. Claude Code has a 5-minute body idle timeout that aborts a streaming model response when no bytes arrive. `API_FORCE_IDLE_TIMEOUT` overrides it. A value of `0` turns the timeout off, which suits a slow gateway or a local model that pauses longer than 5 minutes between chunks. A value of `1` keeps it on for every provider.

```bash
export API_FORCE_IDLE_TIMEOUT="0"
claude
```

Claude Code's stream watchdogs operate independently of this variable, so they abort a long silent pause even with `0` set.